An architecture firm's tool uploads project documents and manages skills before it starts Claude Managed Agents sessions. The developer has one client-side throttle, set to 300 creations per minute, and routes the uploads through it on the assumption that they count as Managed Agents create operations.

They follow different limits. Files API and Skills API endpoints use the standard tier-based rate limits of Claude Platform. The Managed Agents (beta) requests-per-minute figures cover other endpoint groups: 300 for create operations and 600 for all other operations on Agents, Sessions and Vaults, and 60 with 5 concurrent requests for Environments, each per organization.

He splits the throttle. Files and Skills calls get their own pacing, taken from the organization's tier at https://platform.claude.com/docs/en/api/rate-limits. Session creation keeps the 300 figure. The Files and Skills APIs are also out of beta and need no beta header.